`client.leave()` leaves a session in the Zoom Video SDK for Web, and the same method called as `client.leave(true)` ends the session. Two other methods on `client`, the `VideoClient`, return people: `client.getAllUser()` gets the participants, and `client.getCurrentUserInfo()` gets the current user. The Zoom plugin's singleton hierarchy guide lists all four as calls made directly on the client.

```javascript
client.getAllUser()          // get participants
client.getCurrentUserInfo()  // get myself
client.leave()               // leave session
client.leave(true)           // end session
```